**Why the gateway address in Claude Desktop on 3P has no `/v1`**

Claude Desktop on third-party (3P) appends `/v1/messages` to whatever address it is given for a self-hosted LLM gateway. For that reason, an administrator enters the address without a trailing `/v1`: `https://llm-gateway.example.corp` is the right form, and `https://llm-gateway.example.corp/v1` is the form to avoid. The field that holds this address in the in-app configuration window is named **Gateway base URL**.